**Q: If I run `/plugin uninstall` on a project-scoped plugin in Claude Code, my teammates shouldn't be affected, should they? Also, what if a plugin ships an MCP server I already configured by hand?**

You're right, as of Claude Code 2.1.71. That release changed `/plugin uninstall` to disable project-scoped plugins in `.claude/settings.local.json` instead of modifying `.claude/settings.json`, so the change doesn't affect teammates.

Version 2.1.71 also improved deduplication of plugin-provided MCP servers. A plugin's server that duplicates a manually configured one, meaning it has the same command or URL, is skipped. This prevents duplicate connections and duplicate tool sets. The suppressions are shown in the `/plugin` menu.